**The MCP tunnel Dockerfile just says `FROM ${IMAGE}`. Where does the base image come from, and what do I change in the build command?**

You pass it with `--build-arg`, which is why a single Dockerfile adds the forward proxy's CA to either Claude Enterprise MCP tunnel image. For `tunnel-client`:

```bash
docker build --platform linux/amd64 --build-arg IMAGE=us-docker.pkg.dev/anthropic-public-registry/images/tunnel-client@<client-digest> \
  -t registry.example.corp/tunnel-client:<chart-version>-1 . &&
  docker push registry.example.corp/tunnel-client:<chart-version>-1
```

Swap `linux/amd64` for the platform of your nodes or host, `<client-digest>` for the digest that you verified, and `registry.example.corp` for your registry. Choose a fresh tag in place of `<chart-version>-1` on each build. The `tunnel-gateway` command has the same form with its own name and `<gateway-digest>`. Run only the builds that your inspection choice calls for.